Counting calls alone cannot tell you whether a Claude API client will be rate limited. Take a code review bot that pastes large source files into each prompt: its request count may be low while the amount of text it submits each minute is high, and a 429 can follow. That limit is ITPM, input tokens per minute. Generated text has a matching limit, OTPM, or output tokens per minute. Both apply in addition to RPM, the requests-per-minute limit.